A finance operations lead wants a small pilot: only her accounting team should be able to delegate multi-step tasks to Claude, and other departments can follow later. Her admin on Claude Enterprise is about to flip the organization-wide switch and ask everyone else to ignore the new option.

The feature is Claude Cowork, and custom roles are how access is limited by group. The admin creates a custom role with the Claude Cowork capability and assigns it to the accounting group.

Timing matters because of built-in roles. Anyone on a built-in role gets Claude Cowork whenever it is on org-wide, so switching it on now would reach all of those users. If Claude Cowork is currently off, the admin should leave it off until users have been migrated to custom roles. Migration itself should wait until every migrated user is in a group that has a role.